A student robotics team lists what its pit-side assistant needs during a tournament. History should be shortened only between matches. The chat must never stall while a repair is underway. The last few exchanges, along with Claude's thinking behind them, have to survive.

Each item independently points to compaction on demand in the Claude API, which has Claude summarize older turns when the application asks. Choose it over compaction at a token threshold when the application:

- needs to control when compaction occurs,
- can't pause while a summary is written, or
- must keep recent turns and their thinking.

With the threshold kind, the API decides the timing, the work runs inside the triggering request, and kept turns lose their thinking. Both kinds are in beta. On demand uses the `compact-2026-09-04` header and the top-level `compaction` parameter, and it keeps thinking on models with preserved thinking only under specific conditions.